**Questions from Claude Sonnet 5.5 users who run with `between_tools`**

*Does `thinking={"type": "between_tools"}` carry over to Claude Sonnet 5.6?*

No. That value turns thinking off on Claude Sonnet 5.5, and `claude-sonnet-5-6` answers it with a 400 `invalid_request_error`:

```text
"thinking.type.between_tools" is not supported for this model. Use "thinking.type.adaptive" and to minimize thinking, set "output_config.effort" to "low".
```

*Would `"disabled"` work instead?*

It fails the same way, with `"thinking.type.disabled"` named in the message. That is the error developers meet when they arrive from Claude Sonnet 5, 4.6, 4.5 or 4, or from Claude Haiku 5.5 or 4.5.

*What does the rewritten Messages API call look like in Python?*

```python
# Before
client.messages.create(
    model="claude-sonnet-5-5",
    max_tokens=4096,
    thinking={"type": "between_tools"},
    output_config={"effort": "high"},
    messages=[{"role": "user", "content": "..."}],
)

# After
client.messages.create(
    model="claude-sonnet-5-6",
    max_tokens=20000,
    thinking={"type": "adaptive"},
    output_config={"effort": "low"},
    messages=[{"role": "user", "content": "..."}],
)
```

A Claude Sonnet 5 call that used `model="claude-sonnet-5"` and `{"type": "disabled"}` with the same other values ends up at the identical "After" request.

*Why does effort drop from `high` to `low`?*

With adaptive thinking, the model determines when and how much to think, and effort is the sole request parameter that controls the amount on Claude Sonnet 5.6. `low` is the level that minimizes it.

*What if `low` is still too slow?*

Prompt the model to think less, and accept that quality can fall, particularly on tasks that call for reasoning. Remaining on Claude Sonnet 5.5 with thinking off is the last resort, meant only for cases where both earlier options miss your speed target.